**`query()` error behavior in the Claude Agent SDK**

A single-shot `query()` raises in Python, or throws in TypeScript, after it has yielded an error result. Code that loops over several prompts should wrap each `query()` iteration in `try`/`except` (Python) or `try`/`catch` (TypeScript), handle the failure there and continue with the next prompt.

```python
for prompt in prompts:
    try:
        async for message in query(prompt=prompt, options=options):
            if isinstance(message, ResultMessage) and message.subtype == "success":
                print(message.result)
    except Exception as error:
        print(f"Call failed: {error}")
```